The `build-agent` skill in Anthropic's Small Business plugin has a description that states when to trigger it: whenever the owner describes something repetitive they wish were automatic. Its example phrasings include "I do this every week," "build me an agent," "automate this for me," "turn this into a workflow" and "I want this to happen every Monday." An explicit request is not required, because the description also says to use the skill when the owner describes a routine without asking for automation.